**Worked example: ten channels and one experiment**

Suppose an administrator sets up @Claude, the agent that replies when tagged in a connected chat surface and that is backed by remote Claude Code sessions. Ten Slack channels need identical configuration. One of them is where Claude should push and merge code. An eleventh channel is experimental and uses a different default repo. The administrator follows the best practices in `config-guide`, a skill in Anthropic's claude-tag-troubleshoot plugin for Claude Code.

Agent scopes can be configured for a workspace or for a single channel. For the setup that the ten channels share, the administrator configures one workspace agent scope and does not repeat it ten times, since the guide prefers workspace scopes for shared configuration. The experimental channel gets a channel agent scope, because a different default repo is one of the genuine per-channel differences that the guide names. A channel-specific instruction is the other example it gives.

GitHub access is divided between two identity profiles. A read-only profile is bound at org scope, and a write profile is bound only to the channel where pushing and merging are wanted. The guide's rationale is limiting blast radius. The experimental channel has no write profile bound to it, so it can't accidentally write to production repos, and the same protection holds for a misconfigured channel.

The administrator finishes with the check that the guide recommends after any configuration change. In a new thread, they ask Claude to run the plugin's `debug-plugins` skill and confirm what actually loaded inside the container.